`id-token: write` is a workflow permission that GitHub requires before it issues the OpenID Connect (OIDC) token that a cloud provider exchanges for credentials. A Claude Code GitHub Actions workflow running through Amazon Bedrock, Google Cloud's Agent Platform, or Microsoft Foundry needs it, so confirm that it is present when a run reports an authentication error. It sits in the `permissions` block:

```yaml
permissions:
  contents: write
  pull-requests: write
  issues: write
  id-token: write
```